A developer building an AI security server for Claude Enterprise Inference hooks will find the delivery identifier in two places on each request that Anthropic sends. Inside the body it appears as `request_id`. Among the HTTP headers it appears as `webhook-id`. These are one value under two names, so a record saved using the body field matches a record saved using the header. Only Claude Enterprise organizations have access to Inference hooks.